Evolution can be no better than the environment it adapts within, and Datadog ran into that limit with a project it built in September 2025. The project had a council of models produce variants of code, then let benchmarks, tests and production observability, applied as a cascade, determine what survived. The feedback loop became the bottleneck. This closed-loop evolutionary optimization harness is BitsEvolve.